Records in the Claude Code Analytics API are reported per actor, meaning a user or an API key. Four dimension fields split an actor's activity for a day: `terminal_type`, `customer_type`, `subscription_type` and `is_remote`. Every distinct combination of their values produces its own record, so one actor can have several records for the requested date. Adding those records together gives the actor's daily totals.